**Porting file-reference code from Python to Go or C#**

A team whose Python code passes file references to sessions in Claude Managed Agents (beta) may rewrite it in Go or C#. The purpose stays the same: telling a spawn script or `--on-work` handler which files to stage into a self-hosted sandbox, where Anthropic mounts none. The session field is also the same one, but its capitalization changes. Python writes it in lowercase, as `metadata`, while the Go and C# SDKs name it `Metadata`.